Where a secret first showed up decides how much reasoning a Claude conversation loses. Say it was pasted into the fifth message: it is erased from all messages and summaries, any compaction block containing it is deleted in favor of the developer's own summary, and the `thinking` and `redacted_thinking` blocks after that message are removed. Had it been in `system` or `tools`, it would be erased there too and no such block could stay. Personal data that must be deleted follows the same two steps, since privacy and safety outrank preserved thinking.